**Troubleshooting batch moderation replies from the Claude API in Python**

These entries concern the pattern in which several user messages share one prompt and Claude returns a JSON object listing the violations.

**`json.loads` rejects the reply.** First confirm that the code passes it the right string, which is the text of the first text content block:

```python
text_block = next(block for block in response.content if block.type == "text")
assessment = json.loads(text_block.text)
```

Then check the prompt. It should ask for only a JSON object, and its closing notes should include "Do not include markdown formatting or code fences in your response."

**Violations seem to be missing.** Two more closing notes from Anthropic's example prompt address coverage: "Remember to analyze every message for a violation." and "Select any number of violations that reasonably apply." Restore them if they were removed. A message without a violation is not expected in the reply, because the requested `violations` list covers the messages that contain violations.

**A violation is printed beside the wrong comment.** The `id` in each entry is the message's position in the batch that was sent. The lookup must therefore index the same list, in the same order. With `user_comments` as the submitted list and `response_obj` as the parsed reply, the lookup is:

```python
for violation in response_obj["violations"]:
    print(user_comments[violation["id"]])
```

Filtering or sorting `user_comments` between the request and this loop changes the positions and breaks the match.